**Channel reset and its two neighbors in Claude Tag**

A channel reset clears a Slack channel's Claude Tag settings while its sessions and memory stay in place. It is one of three operations that are easy to confuse. Removal goes further and deletes the settings, the sessions, and the memory, with no undo. Changing the channel's settings to turn Claude off serves a separate aim, which is keeping Claude out of the channel. The Claude Tag API is in beta and is open to Claude Enterprise organizations only.